With a hackathon demo due in a day, a student team building a garden-planning assistant keeps finding short snippets, when what they want is a whole chat application that they can run and then reshape.

Anthropic publishes three such applications for Claude Managed Agents (beta). They sit in the `anthropics/claude-quickstarts` GitHub repository under `managed-agents/`. Each is complete and runnable, and each joins Managed Agents to a popular chat framework:

- `managed-agents/chat-sdk` uses Vercel's Chat SDK for a research analyst in a browser chat.
- `managed-agents/assistant-ui` builds a spreadsheet analyst from assistant-ui primitives.
- `managed-agents/copilot-kit-ag-ui` puts a personal finance assistant in a CopilotKit chat through the AG-UI adapter.

The team picks the one whose framework they know best and adapts it to gardening. In all three, the framework draws the chat while a managed session, a running agent instance, does the agent's work server-side.